A tutoring app rebuilds its system prompt from a template on every request. After the team ships a small wording change, students in the middle of long sessions on Claude Fable 5.2 start losing the model's earlier reasoning.

The cause is preserved thinking on the Claude API. On models that have it, each `thinking` block's `signature` records the `system` prompt, the `tools` and every message before the block. The API checks that record when the transcript comes back, and a changed prompt either drops the reasoning (`drop_block`) or fails the request (`error`).

The fix is to render the system prompt once, when a session starts, and save the resulting bytes with the conversation. Every later request in that session sends those stored bytes, whatever the template would produce today. The rule holds through server restarts, deploys, template updates and new client versions.